A developer building a recipe-planning app keeps a folder of hand-written `curl` scripts for checking things in the Claude API, and she has to look up a URL each time she wants a new one. The Anthropic CLI, `ant`, replaces that lookup with one pattern, because it exposes every Claude API resource as a shell subcommand:

```
ant <resource>[:<subresource>] <action> [flags]
```

The resource comes first, an optional subresource is attached with a colon, and the action and flags follow.

```sh
ant models list
ant beta:sessions:events list --session-id session_01...
```

In the first command, `models` is the resource and `list` is the action. In the second, `events` is a subresource of the beta `sessions` resource, `list` is again the action, and `--session-id` is a flag that names the session whose events she wants.